**Passing a version or workspace ID when deleting a Claude API user profile**

A request that deletes a user profile on the Claude API can include a version string and a workspace ID as HTTP headers, and both are optional. The version, for example `2026-10-21`, goes in `anthropic-version`. The workspace ID goes in `anthropic-workspace-id`. These are the two optional string headers of the Delete User Profile endpoint, which is reached at `DELETE /v1/user_profiles/{user_profile_id}`.